**What goes into a tool definition for Claude? Is the description required?**

A client tool (one that your own code runs) in the `tools` array of the beta Claude Messages API has three parts. `name` is the tool's name. `description` is optional, though strongly recommended. `input_schema` is a JSON Schema (draft 2020-12) describing the `input` shape that the model will produce in its `tool_use` blocks.

```json
{
  "name": "get_stock_price",
  "description": "Get the current stock price for a given ticker symbol.",
  "input_schema": {
    "type": "object",
    "properties": {
      "ticker": {
        "type": "string",
        "description": "The stock ticker symbol, e.g. AAPL for Apple Inc."
      }
    },
    "required": ["ticker"]
  }
}
```

Here the schema asks for an object with one required string property, `ticker`.